When a request concerns Zoom's Whiteboard MCP server in particular, and not Zoom MCP in general, the partner-built Zoom plugin in anthropics/knowledge-work-plugins has a dedicated skill that is meant to take priority. That skill covers four topics for the bundled Whiteboard connector: auth, endpoints, ID mapping, and workflows for tools including `list_whiteboards` and `get_a_whiteboard`. Trigger phrases include "whiteboard mcp", "list zoom whiteboards" and "zoom whiteboard id". It carries the setting `user-invocable: false`, and its name is `zoom-mcp/whiteboard`.